**Choosing access for a teammate in a shared Claude project**

On Claude for Work plans (Team and Enterprise), a teammate's access to a shared project depends on what the teammate needs to do. Someone who should read the contents, use the knowledge base and chat, without changing anything, gets read-only access with discussion rights, called "Can view." Someone who should change the instructions, update the knowledge, manage members and contribute actively gets full collaboration power, called "Can edit."